A typo brings down a pet-grooming salon's scheduler. The bot, on `claude-haiku-5-5` through the Claude API, declares `cancel_appointment` in `tools`, but its system message tries to withdraw `cancel_apointment`, and the request returns a 400 error.

In mid-conversation tool changes (beta, header `inline-tools-2026-09-15`), a `tool_addition` or `tool_removal` block points at a declared tool through its `tool` field, using a `tool_reference` with the tool's name. A name absent from `tools` is rejected with a 400. On the Claude API, the error has `error.details.error_code` set to `tool_reference_unresolved`, which the salon's code can check to tell this mistake from other bad requests.

The corrected message matches the declared name:

```json
{"role": "system", "content": [
  {"type": "tool_removal", "tool": {"type": "tool_reference", "name": "cancel_appointment"}}
]}
```